# A conversation about who pulls the trigger in Claude API compaction

*Two engineers are comparing the Claude API's two beta forms of compaction, the feature that replaces older turns with a summary written by Claude.*

**Ines:** If we pick compaction at a token threshold, what do we write?

**Tomas:** One parameter on the requests we already send. We set a trigger, and the API compacts once input tokens reach it. We append the response as we always do, and the API drops whatever came before the compaction block.

**Ines:** And compaction on demand?

**Tomas:** There the decision is ours, made by sending a request. We write a loop that asks for the summary and swaps it in. The block that comes back leads the `messages` array and stands in for the messages it covers.

**Ines:** That's more code. What do we get for it?

**Tomas:** Control over timing, for one. It can also run in the background: the summary request goes out, work carries on, and we swap the block in on arrival. Background compaction can be combined with keeping recent turns, too.

**Ines:** Couldn't the threshold kind run in the background as well?

**Tomas:** No. It happens inside the very request that reaches the threshold.

**Ines:** So how do we choose?

**Tomas:** On demand is for an application that must control when compaction occurs, can't pause while a summary is written, or has to keep recent turns along with their thinking. Threshold is for when we want the API to manage context inside ordinary requests.

**Ines:** Our tutoring chat can't stall in the middle of a lesson.

**Tomas:** Then on demand is our fit, provided it's available on our platform.